A developer at a hotel booking service installed Claude's private link to the reservations API with Helm, and now needs to shut it down. The organization's Owner has already removed the connectors in claude.ai.

Stopping the Helm-installed stack of a Claude Enterprise MCP tunnel means scaling the deployment to zero, waiting for the gateway pods to be deleted, and then uninstalling the release:

```bash
kubectl -n mcp-tunnel scale deployment/mcp-tunnel --replicas=0
kubectl -n mcp-tunnel wait --for=delete pod --timeout=330s \
  -l app.kubernetes.io/instance=mcp-tunnel,app.kubernetes.io/component=gateway &&
  helm uninstall mcp-tunnel -n mcp-tunnel
```

The `&&` lets `helm uninstall` run only when the wait succeeds. On his first attempt the 330-second wait times out. In that case, he checks `kubectl -n mcp-tunnel get pods` for a stuck pod before running the commands again. These commands assume the install name `mcp-tunnel`, and an install with another name substitutes its own.